**If I turn on `modelPrefer1mContext` in our third-party Claude Desktop deployment, everyone gets switched to the 1M-context model, right?**

No, saved model selections are never changed. The setting, added for third-party (3P) deployments in Claude Desktop v1.28929.0 (2026-08-11), affects only users who have not yet chosen a model. When it is `true`, such a user starts on the 1M-context variant of the default model, provided that the deployment marks or reports that model as 1M-capable. Auto-discovered models count too. Anyone who already picked a model keeps that pick. The default value of `modelPrefer1mContext` is `false`, so nothing happens until you set it.